A pharmacy-stock checker written in Python lets Claude look through wholesaler catalogs. Its developer runs the request loop personally and has reached the branch where one browser action has failed and others from the same response are still waiting. The question is which dictionary to return for those.

The checker uses the browser toolset in the Anthropic Python SDK, which is in beta. Without the SDK's tool runner, the loop must leave a turn's later calls unexecuted after a failure and build their answers directly. Here `call` is the skipped `tool_use` block and `results` collects the turn's answers:

```python
if failed:
    results.append(
        {
            "type": "tool_result",
            "tool_use_id": call.id,
            "toolset_name": call.toolset_name,
            "content": "Not executed: an earlier action in this turn failed.",
            "is_error": True,
        }
    )
    continue
```

The ID and toolset name are copied from the call, and the `content` text must match exactly.